To see how each support chatbot is performing, a team can look at four per-agent measures: conversations, sentiment, escalations and ratings. For sales follow-up in a CRM, it can draw on the leads and customer data its chatbots have gathered. Claude can read both kinds of information from a Chatbase workspace when it is connected through the Chatbase MCP server, the plugin Chatbase lists in the Claude marketplace.